Categorical columns holding 3-20 distinct values are the starting candidates for finding natural groups in a dataset. From there, the distributions of metrics are compared across the category values, segments that behave significantly differently are sought out, and segments are tested to see whether they are homogeneous or hide sub-segments. This method is labeled segmentation discovery in `/explore-data`, a skill of the data analyst plugin in Anthropic's knowledge-work-plugins GitHub repository.